**Code Mode in Claude Code: who can use it, and on which models?**

Code Mode, the experimental opt-in in which Claude writes JavaScript to call tools, works in interactive terminal sessions. Anthropic's November 12, 2026 announcement says that it works with a Claude subscription or a Claude Console account, on Claude Opus 5.5, Claude Sonnet 5.5, Claude Haiku 5.5, or Claude Fable 5.2. A December 10 update added cloud providers such as Amazon Bedrock, on Claude Code version 2.1.331 or later. There are exclusions: Code Mode isn't available through gateways, and it isn't available to organizations that use the HIPAA configuration or zero data retention. The Code Mode docs list other requirements.